# How to proofread a Claude Approvals policy file before merging

Claude Approvals reports on each GitHub pull request who still has to approve, using the rules in a YAML policy file such as `.claude/approvals.yml`. These steps catch four refusals, each named by the opening words of its message.

1. **Close every quote and bracket, and remove tabs.** An unclosed quote, an unclosed bracket or a tab can produce "this is not YAML". The message names a line, and the fault is to be looked for near it. Use spaces for indentation.

2. **Check the quoting inside conditions.** A login takes single quotes, and a bot takes the `bot:` prefix and its name without quotes:

   ```
   "pr/opened_by = 'ana-acme'"
   "pr/opened_by = bot:dependabot"
   ```

   These two forms resolve "a login goes in single quotes inside a condition". The first line ends with a single quote followed by a double quote, so confirm that both are present.

3. **Rewrite negations.** Conditions have no NOT. If you see "a condition has no NOT", replace the negation with the opposite operator.

4. **Verify each key twice.** Read its spelling, and then confirm its level by comparing it with the top-level keys and the rule keys. Both checks answer the message "no key of this name is read at this place".

5. **Read the check on your pull request.** **Policy files in this change**, in the summary of the **Claude Approvals** check, lists the messages for the copy in your pull request. Fix them there when the title is **This change breaks a policy file**.